A piano-practice coach treats blank fields as corrupt data. Whenever Claude's reasoning text comes back empty, the app writes "(no reasoning available)" into the gap before saving the conversation and sending it on.

Nothing is corrupt, and the placeholder does nothing. On the Claude API, a `thinking` block may have an empty string in its `thinking` field under any value of `display`, the setting that controls what text the block shows. The block is valid as long as it has a `signature`. Text added to an empty block is ignored, so the app should store and return the block as it arrived.

The app also shouldn't label these blocks as redacted. An empty `thinking` block from `display: "omitted"` differs from a `redacted_thinking` block, which the API can return, with encrypted data and no text, when part of the reasoning is redacted for safety.